The Admin API is the scriptable alternative to the Claude Console for adding a Google Cloud KMS customer-managed encryption key (CMEK) on Claude Platform and attaching it to a workspace. Both routes cover the part of setup that happens in Claude, once the key exists in Google Cloud. Organizations on Claude Models on Google Cloud (Anthropic managed) follow the Claude Platform steps for adding and attaching their key.